# Reference table: what a new Code tab session starts with in Claude Desktop

Releases between 2026-09-24 and 2026-10-01 changed several starting conditions for sessions in the Code tab of Claude Desktop. "3P" marks third-party deployments.

| Condition | Release | Scope | What changed |
|---|---|---|---|
| Fast mode | v2.9939.2 (2026-09-24) | 3P, Code and Cowork | Claude Code started with fast mode off, and `/fast` reported it as not available. |
| Permission mode | v2.9939.2 (2026-09-24) | 3P | Sessions started in Auto mode unless `autoModeEnabled` was `false`, where the selected model supported it. |
| Max effort | v2.16120.0 (2026-09-29) | Code tab | Max applied to the current session only. |
| Context window | v2.19675.0 (2026-10-01) | 3P, behind a gateway or custom base URL | The default rose from 200K to 1M tokens for the models named below. |

The 1M default covered Opus 4.7 and later, Sonnet 5 and later, and Fable 5 and later. Before that release, a user had to pick the "1M context" option to go beyond 200K.

Max effort followed the behavior of the Claude Code CLI, so new sessions no longer started at Max.

For Auto mode, an unset `autoModeEnabled` began to offer it in the Code tab, where `true` had been required. Cowork did not change and offers it only on `true`. Administrators can keep it off with `false`, or with `disableAutoMode` set to `"disable"` in Claude Code's `managed-settings.json`.

The model list also grew in this period: v2.9939.4 (2026-09-27) added support for Claude Sonnet 5.5.